Headers come last for a non-streaming Claude API call: the API sends them only when the whole response is ready. Waiting for headers therefore means waiting for the entire generation. This matters when choosing a time limit in the Anthropic TypeScript SDK, because the value has to leave room for all of Claude's response time and for reading the body afterward. The option that sets this per-attempt limit, in milliseconds, is `timeout`.